**Questions and Answers for Teams Adopting the instrument-data-to-allotrope Skill**

*Where does the skill live, and what does it do?*
It belongs to the bio-research plugin in Anthropic's GitHub repository anthropics/knowledge-work-plugins. It accepts laboratory instrument output in PDF, CSV, Excel or TXT form and writes Allotrope Simple Model (ASM) JSON or flattened 2D CSV, with support for auto-detecting the instrument type.

*How does the skill describe its own status?*
It calls itself an example skill. It demonstrates how skills can support data engineering work, namely automating schema transformations, parsing instrument outputs and generating production-ready code, and it says the pattern fits any workflow that converts between formats or validates against organizational standards.

*How can an organization make it fit local standards?*
There are three routes. Company schemas or ontology mappings can be added to the `references/` files. An MCP (Model Context Protocol) server can connect to whichever system defines the schemas, such as a laboratory information management system, a data catalog or a schema registry. The `scripts/` can be extended for proprietary instrument formats or internal data standards.

*What is needed for a first conversion?*
Install with `pip install allotropy pandas openpyxl pdfplumber --break-system-packages`, then run:

```python
from allotropy.parser_factory import Vendor
from allotropy.to_allotrope import allotrope_from_file

asm = allotrope_from_file("instrument_data.csv", Vendor.BECKMAN_VI_CELL_BLU)
```

*Will the validator reject a unit it does not know?*
Not by default. Unknown techniques, units and sample roles produce warnings for manual verification, so values that Allotrope adds later are not blocked. The `--strict` option of `scripts/validate_asm.py` makes such warnings errors. The rules derive from the Allotrope ASM specification of December 2024 (https://gitlab.com/allotrope-public/asm), with a last update on 2026-01-07.